"The biggest efficacy lever has been giving the model test beds, live systems, and running the PoCs." That was one offensive-security team's verdict after six weeks of using its vulnerability-scanning harness. PoCs are proofs of concept, and the team counted a finding as a true positive only when the agent managed to build one and execute it on the test bed. Anthropic quotes the team in the sandbox step of "Using LLMs to secure source code," its guide published on May 27, 2026.